**Q: The seller says his lawyers structured our Anthropic share deal so the company's restrictions don't apply, and that board paperwork isn't needed. That seems like a sign of a sophisticated seller to me.**

Anthropic treats both statements as reasons for extra caution. It specifically warns about anyone who claims to have structured a transaction to avoid company restrictions, and about anyone who cannot provide documentation that the board approved the transfer. Board approval is central because Anthropic's bylaws make any sale or transfer of its stock, or of any interest in it, void unless the Board of Directors approved it. A buyer in an unapproved deal is not recognized as a stockholder and has no stockholder rights. Have your own independent legal and financial advisors review the offer before you invest.